A gym chain's engineer is about to absorb the billing specialist into the main assistant. Until now only that specialist could cancel memberships, and it often talked a member through a plan change over several messages.

Two rows of the break map in Anthropic's single-agent-loop-kit apply, both after a fold (a subagent turned into a skill and tools in the main agent) or a merge of subagents. An "unwanted write" happens because the main agent can now change things only a specialist could. To notice it, every task lists the writes it expects and the grader fails any other write. The kit's `compare.py` script also lists tasks whose writes changed. A "lost thread" concerns a conversation that a specialist carried over several turns. It is caught by a multi-turn task in each domain that takes more than one turn, graded at the end.